Two volunteers building a public library's "what should I read next" chat disagree. One wants the Claude API to decide where the reusable part of each request ends. The other wants to mark those points himself but has no layout in mind.

Claude's prompt caching supports both. A cache breakpoint is a marker for where a cached prefix ends. With automatic caching, the platform places breakpoints and nobody positions them by hand. With explicit cache breakpoints, the developer chooses the spots.

For the explicit route, a working layout comes from the Claude API skill in Claude Code. On the code behind Anthropic's caching measurements, the skill set three breakpoints:

- one on the system block
- one on the newest user turn
- one on the user turn before that

If the volunteers have no reason to control placement, automatic caching spares them the decision.